A link can stand in for the file when requesting citations from a PDF with the Claude API. The user message holds two content blocks: first the document with citations enabled, then a `text` block asking something about it. The document's source has just two keys, `type` and `url`, and is known as the `url` source type. The message content in Python SDK form:

```python
content = [
    {
        "type": "document",
        "source": {
            "type": "url",
            "url": "https://assets.anthropic.com/m/1cd9d098ac3e6467/original/Claude-3-Model-Card-October-Addendum.pdf",
        },
        "title": "Model Card Addendum",
        "citations": {"enabled": True},
    },
    {"type": "text", "text": "What topics does this document cover?"},
]
```